Each quarter, an IT coordinator at a university lab reports how old each agent environment is, when it last changed and whether it has been retired. He has been jotting those dates in a notebook.

The Claude API (beta) already records them on the `BetaEnvironment` object, the resource that `POST /v1/environments` returns. `created_at` tells when the environment was created, `updated_at` when it was last updated, and `archived_at` when it was archived. All three use RFC 3339 timestamps. `archived_at` is the one that can be null, which means the environment has not been archived. A newly created environment shows values like these:

```json
{
  "archived_at": null,
  "created_at": "2026-03-15T10:00:00Z",
  "updated_at": "2026-03-15T10:00:00Z"
}
```

His report script should test `archived_at` for null before parsing it as a date.